More than 5,000 sessions across the requested projects is too many for a by-project listing of remote (cloud-run) sessions in the Claude Compliance API. The count is the combined total for all projects named, and exceeding it makes `GET /v1/compliance/apps/sessions/remote` fail with status 400 and type `invalid_request_error`. Naming fewer projects is one remedy. The other is an unfiltered listing matched on `claude_project_id`, which leaves out some sessions. The limit applies to the `project_ids[]` filter.